The maintainer of a genealogy research app is writing a team rule on when tool arguments should be sent piece by piece as Claude produces them. The app has a streaming chat, a non-streaming export job, its own tools, and Anthropic's web search.

On the Claude API, the recommended default is `eager_input_streaming: true` on each user-defined tool whenever the request streams, whether through `client.messages.stream(...)`, `stream=True`, or a tool runner with streaming on. The setting stops the API from buffering and validating each tool-input parameter before sending it.

The rule has three exceptions:

- Non-streaming requests ignore the field, so the export job omits it.
- Server tools such as `web_search`, `code_execution` and `mcp_toolset` don't have it as a valid field.
- A client with no way to handle invalid JSON should leave it off.

For this app, the flag goes on the custom tools in the streaming chat only.